While preparing a call-center summarization product for customers who want nothing stored, a developer looks up which storage settings each Claude model permits on Amazon Bedrock. For one model, the lookup finds nothing, and he wonders whether to drop it.

He is setting up zero data retention (ZDR), and the lookup is the request that reports a model's effective mode and its `allowed_modes`. Only the `bedrock-mantle` endpoint has that request. A model that it can't find might be offered only on Amazon Bedrock's other endpoint, `bedrock-runtime`, so the missing result doesn't settle whether the model works with ZDR.

He adds the model to a list for later. Once the retention mode of the ZDR account is set to `none`, he tests the model with a request. An answer from Amazon Bedrock shows that the account can use it with ZDR.